**Defining an MCP tool that needs no input**

Some tools need nothing from the caller, such as one that reports the server's current time. In the Model Context Protocol (MCP), specification version 2026-07-28, such a tool can be defined with an argument schema of type object that names no properties and refuses any extra ones. The keyword that refuses them is `additionalProperties`, set to `false` inside `inputSchema`:

```json
{
  "name": "get_current_time",
  "description": "Returns the current server time",
  "inputSchema": {
    "type": "object",
    "additionalProperties": false
  }
}
```